**How to ground Claude's answers in web content and your own index**

Suppose a research assistant built on Claude Platform must combine public information with a company's product knowledge base.

1. **Find current information.** Give Claude the web search tool, a server tool for searching the web.
2. **Read specific sources in full.** Add the web fetch tool, another server tool. Given a URL, it retrieves the full content of a web page or a PDF document.
3. **Limit the reachable sites.** Web domain restrictions are lists of allowed or blocked domains, and they govern both the web search and web fetch tools.
4. **Trim what enters the context.** Each of the two tools offers dynamic filtering. Claude writes and runs code that filters the search results or fetched content before any of it reaches the context window.
5. **Bring in your own results.** Run the query against your knowledge base and pass the hits as search results, which are content blocks carrying a source and a title. Claude can cite these in the same way that it cites results from web search.
6. **Cache the stable parts.** Prompt caching reuses a prompt prefix from a recent request. With explicit cache breakpoints you put `cache_control` on individual content blocks and so decide exactly what is cached. The alternative, automatic caching, relies on a single top-level `cache_control` field.
7. **Check the size first.** Token counting tells you how many tokens a message holds before you send it to Claude. If old tool results pile up over many turns in the Messages API, context editing can clear them from the history.